**Decision guide: choosing a Claude in Chrome use case by tag**

Claude Academy lists use cases for Claude in Chrome, and several of them carry a tag that indicates the area of work: Sales, Product, or Personal. Matching a need to a tag narrows the choice quickly.

**The need is recording sales calls.** Claude in Chrome can log sales calls to a CRM, meaning a customer relationship management system. The matching entry is "Log sales calls to your CRM", tagged Sales and listed at 10 minutes.

**The need is gathering numbers from dashboards.** For this job, Claude in Chrome can pull metrics from analytics dashboards. Look for "Pull metrics from analytics dashboards", which has the Product tag and is also listed at 10 minutes.

**The need is deciding between products offered on different websites.** Claude in Chrome can compare products across sites. Despite the word "products" in its title, "Compare products across sites" is tagged Personal, not Product. Its listed time is 15 minutes.

**The need is tidying stored files.** When the files are in Google Drive, Claude in Chrome can organize them. "Organize files in Google Drive" is the second Personal entry, at 15 minutes.

Among these four entries, the time follows the tag. The Sales and Product use cases are listed at 10 minutes each, while both Personal use cases are listed at 15.